**Q: I mounted a volume for the MCP Inspector container and didn't set a key. The secrets file is mode `0600`, so only I can read it, correct?**

That's not correct. With a volume on `/home/node/.mcp-inspector` and no key, the MCP Inspector writes secrets in plaintext to `secrets.json` on the volume. The file collects every OAuth token acquired, plus every client secret and every stdio `env:` value (an environment variable value for a spawned server) that you save.

Despite the `0600` mode, these parties can read it:

- root
- every member of the host's `docker` group
- anyone who gets a backup, snapshot or copy of the volume

To encrypt the file, generate a key, keep it outside the volume, its backups and any repository, and pass it with `MCP_INSPECTOR_SECRET_KEY_FILE`. Encrypted secrets on disk still carry moderate risk.